**Gateway totals versus the provider's invoice**

Nadia, a controller at a manufacturing firm, wants to charge departments using the dollar figures from the company's Claude apps gateway. The figures are close to the provider's numbers but don't match exactly.

The gateway's usage meter exists to drive spend limits. After each response, it reads the token counts and adds the cost to the daily, weekly, and monthly counters. Those amounts are USD estimates, so for billing Nadia should reconcile against the provider's usage reporting.

One case involves estimating the token count itself. When a streamed response ends without the final token counts from the upstream, the provider that served the request, the meter estimates the output at about four characters per token.